A city transit help desk gave its agent the official timetable as reference material that must not change. A developer then notices that a shell command from the agent rewrote a departure time on disk, and asks whether other sessions will receive the wrong time.

They won't. In a self-hosted Claude Managed Agents (beta) sandbox, a memory store is a set of Anthropic-held files that the SDK's `EnvironmentWorker` downloads under `/mnt/memory/`. Attaching it with `access: "read_only"` makes the `write` and `edit` tools refuse changes, but `bash` is not blocked locally, so a shell edit can alter the sandbox's copy.

Such an edit goes no further. Nothing uploads from a read-only store, and the next remote change overwrites the local modification. Until then the altered text sits in that sandbox's file, while the timetable stored on Anthropic's side stays intact.